**Can the supplier-quote-request skill in the Claude for Manufacturing plugin just drop its documents in a text file instead of filling up the chat?**

It can't. The skill prints its documents in the reply in full, on the grounds that a document only on disk "has been neither seen nor checked." An additional saved copy is fine as Word or Excel, never `.txt`, but a file in place of the reply is not. The bid comparison is the one report saved as a page instead. A record handed to another skill is saved and summarised, never pasted as raw YAML. The name on an approval is always asked for and is never taken from the account.